**Telling iOS meeting users which Zoom AI features are active**

An iOS app that embeds a Zoom meeting can tell its users which AI features are active by building a list of labels and displaying it in an alert. "Meeting Summary" goes in when `aiController.isFeatureAvailable(.smartSummary)` is true, and "Smart Recording" goes in when `aiController.isFeatureAvailable(.smartRecording)` is true. If neither check passes, no alert appears. Here `aiController` is the Zoom Meeting SDK's AI Companion controller. The meeting-sdk reference in the Zoom plugin for Claude (`anthropics/knowledge-work-plugins`) presents this Swift pattern as the function `showAICompanionInfo()`.

```swift
guard let aiController = getAIController() else { return }

var features: [String] = []

if aiController.isFeatureAvailable(.smartSummary) {
    features.append("Meeting Summary")
}
if aiController.isFeatureAvailable(.smartRecording) {
    features.append("Smart Recording")
}

if !features.isEmpty {
    let message = "AI Companion features active: \(features.joined(separator: ", "))"
    showAlert(title: "AI Companion", message: message)
}
```